**`_repos/clones/<host>/` and clone folders in the Claude Code self-hosted runner**

`_repos/clones/<host>/` in the base folder became the place where the self-hosted runner puts a second host name's clone of the same owner/name, as of Claude Code 2.1.329 (November 19, 2026). No clone was moved by that change. The release also changed repositories with unusual characters in their address path to clone anew in a new folder. For those, rules and volumes naming the old folder stop applying, and the old clone stays put.